Launch day communications for Claude Cowork, Anthropic's product for delegating multi-step tasks to Claude, cover three things. The organization sends the onboarding guide with install instructions, or confirms that the app has already been pushed through MDM (mobile device management). It announces the support channel and the office hours schedule. It also makes champions, the enthusiastic adopters chosen for each department, available within their departments to help with first-time setup and answer questions.